"Chat and Cowork unified" is a selectable option in four charts of the Enterprise analytics dashboard: Active users, Active members, Total spend, and Spend by model. It stands for the new unified Claude experience, which brings chat and Cowork together. On the Overview page, the See all members table has a column named "Messages in Chat and Cowork unified." The Top connectors and Top skills cards don't include it yet.